Timing, not configuration, determines which admin credentials on Claude Platform can work with Safety Cases. A key from a test organization has no access, and neither does one issued before the beta Safety Cases API was available to the organization; waiting will not change that for an older key. What works is a Console Admin API key that an organization admin creates during availability, with no scopes to choose. Since all such keys qualify, restrict who creates and holds them, and remove the spare ones.